A performance dismissal that seems to come out of nowhere, with no performance improvement plan (PIP), written warnings or documented feedback, invites the question "Why now?" A coworker who behaves the same way and keeps the job points to disparate treatment. Skipping a process promised in an offer letter, handbook or any other writing points to breach. Anthropic's employment-legal plugin labels these three risks thin documentation, comparator problem and contract/handbook promise, and includes them in the default flag set of its termination-review skill.